**Sizing the output cap when compaction is on**

*Our replies are short, so `max_tokens` is small. We also use compaction. Any reason to raise the cap for Claude Opus 5.6?*

Yes. Compaction, which is in beta, has the model write a summary, and Claude Opus 5.6 writes longer ones than Claude Opus 5.5. A cap that suited the older model's summaries may be too tight, and with a low `max_tokens` the summary can come back cut off or be missing altogether.

Size the value to leave room for the summary, however brief your normal replies are. In Java and PHP the setting is `maxTokens`, and in C# and Go it is `MaxTokens`.